**Read-only mode doesn't freeze a Claude Tag Bundle's plugins**

Read-only mode doesn't stop a person from editing a Bundle's plugin list in claude.ai. The list can also grow when someone connects a credential, because claude.ai then adds Anthropic's plugin for some services. Either change can happen between your requests to the Claude Tag API (beta, Claude Enterprise organizations only). Since Update Bundle Plugins removes whatever you leave out, anyone keeping a separate copy should read the current list first and merge in the plugins added since the last request.